**Where in the Telegram app do I copy the group ID for the Claude Code Telegram plugin?**

You won't find it there, because the Telegram UI does not show it. The Telegram plugin for Claude Code keys groups by supergroup ID, a negative number with a `-100` prefix, for example `-1001654782309`. There are two ways to get it. One is to add @RawDataBot to the group temporarily; it dumps a JSON blob that includes the chat ID. The other is to add your own bot to the group and run `/telegram:access` in Claude Code, which shows recent groups that messages were dropped from. Then enable the group with `/telegram:access group add -1001654782309`, using your own ID.